**`bedrock.DefaultVersion` is gone after a Go SDK bump. Moved somewhere?**

It was removed. The Anthropic Go SDK release for Claude API version `2026-10-21` deletes both `bedrock.DefaultVersion` and `vertex.DefaultVersion`, so any code that references either identifier has to be edited. Search the whole repository, tests included, for the two names.

Check your toolchain during the same upgrade. This release of the SDK requires Go 1.25 or later, which applies to developer machines, CI images, and build containers alike. A team still on an older Go version needs to update it before adopting the SDK release that uses `2026-10-21`.